After someone revoked a model provider credential by mistake, every server behind an insurance-quoting agent began answering `503` on its readiness check. The on-call developer wants to understand why, and how quickly the check notices such a change.

A self-hosted Claude Managed Agents server tests its inference credential, the one it uses for model calls, on a schedule. `health.check_interval` (`CMA_HEALTH__CHECK_INTERVAL`) sets how often, with a default of `60s` and a minimum of `5s`. Because `health.upstream_affects_readiness` (`CMA_HEALTH__UPSTREAM_AFFECTS_READINESS`) defaults to `true`, the readiness probe answers `503` while the inference provider rejects that credential.

To check more often and keep the `503` behavior:

```yaml
health:
  check_interval: 15s
  upstream_affects_readiness: true
```

Setting `upstream_affects_readiness` to `false` stops a rejected credential from producing that `503`.